Clio provides Anthropic employees with no access to raw user conversations or customer-specific data when it is used for research or to analyze product usage in aggregate. A different version of Clio, which Anthropic uses to improve its safety systems, works otherwise: the results of its runs can be linked back to individual accounts, and strict access controls limit viewing to a small number of authorized staff.